A defensive-minded developer adds guards throughout her patch to the Anthropic SDK for PHP, confirming that server replies and arguments have the expected types. She argues the errors will be clearer.

REVIEW.md in anthropics/anthropic-sdk-php flags this as Important: a new runtime check of an API response, including a model's tool input, or a new runtime type check of input the caller's types cover, where the code could go on without it. A clearer error for a value that would fail anyway is not a reason, nor is being more idiomatic or robust.

Four cases are exempt: a null check on an optional value; a value deciding a security or permission question; a tool runner parsing a model's tool input into the tool's declared type; and reading into an error body that may not be an object where that read would otherwise throw, with the fields read still passing through as-is.